**Q: Did the Claude SDKs get some kind of update for browser and computer use recently? When was that?**

Yes. Anthropic posted an entry in the Claude changelog on October 7, 2026, announcing that its Python and TypeScript SDKs now run the tool loop for browser use and computer use. The tool loop is the repeated cycle of handling tool calls and their results, and the SDK now takes on that job for these two tools. The changelog entry labels the feature as beta and lists API as the account type. The same announcement says the SDKs also handle the developer's URL and file policies and the developer's approval callback.